**How do I compute just the retry's cost when Claude Opus 4.8 picks up a request that Claude Opus 5.5 declined?**

Price the retry as an ordinary Claude Opus 4.8 request. Take Anthropic's example of 20,000 uncached input tokens and a 1,000-token answer, in USD:

- Input: 20,000 tokens at $5 per million = $0.10
- Output: 1,000 tokens at $25 per million = $0.025
- Retry total: $0.125

The example assumes that the input comes to the same token count on both models. The $0.125 stays the same whether or not the Claude Opus 5.5 refusal is billed. If that refusal arrived before any output in a billed category, add $0.08 for its 20,000 input tokens at $4 per million, which brings the total to $0.205.